**Imports for a file that streams with `MessageContentAggregator`**

*I'm splitting our Claude streaming logic into its own C# file. It builds `MessageCreateParams`, calls `CreateStreaming` and collects events with `MessageContentAggregator`. I only put `using Anthropic;` at the top. What else belongs there?*

Add two more. Streaming code of this shape in the Claude API C# SDK imports three namespaces: `Anthropic`, `Anthropic.Helpers` and `Anthropic.Models.Messages`.

```csharp
using Anthropic;
using Anthropic.Helpers;
using Anthropic.Models.Messages;
```

That set accompanies the usual aggregator pattern: define the `MessageCreateParams`, create the `MessageContentAggregator`, read `RawMessageStreamEvent` items from `client.Messages.CreateStreaming(parameters).CollectAsync(aggregator)` with `await foreach`, and finish with `aggregator.Message()` to get the final `Message`.